One user query has to be expressed in each connected tool's own search syntax, so Claude is told to build a separate targeted sub-query per tool. The `from:` filter becomes a sender condition in both chat and email, and dates become time-range filters in both. Chat also turns `in:` into a channel or room, while email turns `type:` into attachment filters or subject-line searches. These mappings come from the `search` skill of Anthropic's enterprise-search plugin.